**Q: I'd like to match the environment behind the Claude Cookbook's RAG notebook as closely as I can. What Python and data library versions did its saved run have?**

The recorded setup run of the Claude Cookbook guide "Retrieval augmented generation" (published July 2, 2024) used Python 3.11. Its data manipulation and visualization libraries were at these versions:

- pandas 2.0.3
- numpy 1.24.4
- matplotlib 3.7.2
- seaborn 0.12.2
- scikit-learn 1.5.1

Those numbers describe what was installed in that run, and the guide's install commands don't pin them:

```python
%pip install pandas
%pip install numpy
%pip install matplotlib
%pip install seaborn
%pip install -U scikit-learn
```

To reproduce that environment, request the listed versions yourself when installing.